A good answer to a stakeholder's data question uses their vocabulary, breaks the number down by segment, change and date, and leaves them something to refresh on their own later. Three habits in a Claude Cowork prompt produce that: quote their exact words, ask what's driving the move, and request a chart spec. For example:

```
Here's the question from the business: "Why is gross margin down in EMEA this quarter?" Write the SQL to answer it, run it against the warehouse, and tell me what's driving the move. Then give me the chart spec to add to the dashboard so nobody has to ask again.
```